A coffee importer's analyst wants an assistant that finds harvest reports, opens the pages, and runs calculations on the figures. Her first sketch includes a search wrapper, a page downloader, and somewhere to run code.

Claude Platform's server tools run on Anthropic's infrastructure, and examples include `web_search`, `web_fetch`, `code_execution` and `tool_search`. With these, results normally come back directly, and her application does not handle execution.

The plan changes slightly when she adds her own function for reading warehouse inventory. That function is a client tool, which her application runs after Claude returns a `tool_use` block. If Claude calls a server tool in the same group of parallel tool calls as that client tool, the direct-results behavior does not hold. Her code should not assume it for such mixed groups, and Anthropic's "Stop reasons and fallback" page covers the case.